An engineering manager with a growing bug backlog wanted to know whether reliability engineers at large software companies use AI coding help for real repair work. One example comes from Anthropic's customer case study on Slack. Robert Ansel, Staff Site Reliability Engineer at Slack, said the team uses Claude Code to fix bugs and help teams move faster. Claude Code is Anthropic's agentic coding tool; Anthropic says it understands a codebase, edits files, and runs commands. This use is separate from the customer-facing Slack features built on Claude models, such as search and summaries. Ansel's statement concerns how the team itself works. The manager noted the two uses Ansel named, bug fixing and moving faster, and attributed them to him.